"We already have a limit," a developer at a wine distributor wrote in code review, pointing to one constant in the agent that audits the company's pricing rules. The agent is adapted from Claude Platform's Python orchestration mode example, where a Workflow tool fans subtasks out to parallel subagents.

```python
subtasks = all_subtasks[:MAX_TOTAL_SUBTASKS]
```

That line bounds a single Workflow call, and `MAX_CONCURRENT` bounds only how many subagents run at once. Neither one counts across calls. When subtasks are dropped, the tool result even tells the model to rerun them in a follow-up Workflow call, so one session can contain several full batches.

Session-wide budget enforcement is a separate piece that a harness for real workloads typically adds. It tracks the total number of subagents launched over the entire session and refuses to exceed a hard cap, so a runaway plan cannot exhaust the quota.